To let people who are not analysts ask data questions where they already work, Anthropic's data team put an analytics agent in Slack. Its answers rest on the governed definitions that the company's analysts rely on, and anyone at Anthropic can ask it a question. The team found that this deployment was quite a different motion from making the agent accurate in the first place. The product underneath the agent is Claude Tag, which was in public beta as of August 2026.